The head of a consulting practice has spent years refining how her firm runs a client assessment. She wants to know whether that process is the kind of thing worth packaging for the firm's AI agent, and what else might qualify.

Anthropic's guide "Building effective AI agents" lists four cases for using Agent Skills, which are modular packages that add knowledge, workflows and tool integrations to an agent:

- Domain-specific expertise, such as financial analysis, legal review or scientific research.
- Standardized workflows that an organization has refined.
- Specialized tool integrations, such as databases, APIs and internal systems.
- Industry-specific best practices and compliance requirements.

Her assessment process fits the second case directly. The firm's methods of financial analysis would fall under the first, and a connection to its internal project database would fall under the third.